**I remember our Postgres username. Can't I paste `CMA_PG_USER` into `.env` to get past this Compose error on my self-hosted Claude Managed Agents upgrade?**

Don't. With only that variable set, or with a wrong volume name, the stack starts with an empty database. During an upgrade, add `CMA_PG_USER` or other names by hand only if the error from `keep-names.sh` asks for them.

The message `required variable CMA_PG_USER is missing a value` means `.env` lacks your database and volume names, and Docker Compose stops without them. Recording those names is the job of the `keep-names.sh` script, so the fix is to run it again.